**`codeModeWithSandboxEnabled`**

`codeModeWithSandboxEnabled` is a configuration key for Claude Desktop on third-party (3P), version 19.39161.0 or later. Set to `true`, it lets users turn on Code Mode, the experimental Claude Code feature in which Claude writes scripts that call its tools, in Code sessions that use the sandbox.

A second setting is needed when Claude Code managed settings on the device or on an SSH host also require the sandbox. Set `sandbox.allowCodeMode` to `true` in every file or profile that has that requirement.

Code Mode scripts run outside the sandbox, so they can reach hosts outside `allowedEgressHosts` if a web page or file misleads Claude.